# Questions and answers about the `brand-review` skill

**What is it?**
`brand-review` is a skill in the Marketing plugin, found in Anthropic's GitHub repository `anthropics/knowledge-work-plugins`. It measures marketing content against a brand voice, a style guide and messaging pillars (a brand's recurring key themes). Deviations are flagged by severity and come with specific before/after fixes.

**When is it meant to be used?**
The skill is intended for a draft that is about to ship, for an audit of voice consistency and terminology, and for screening copy for legal flags such as unsubstantiated claims and missing disclaimers.

**Does the content have to be pasted in?**
No. Pasting works, and so does a file path, a knowledge base reference like a Notion page or shared doc, or a URL to a published page. Multiple pieces can be submitted for batch review.

**What gets reviewed when there are no brand guidelines?**
A generic review covers three things. Clarity means a main message that is clear within the first paragraph, concise sentences, a logical structure and no unclear references. Consistency applies to tone, formatting and terms, with no alternating between synonyms for the same concept. Professionalism means freedom from typos, grammatical errors and awkward phrasing, a tone that suits the audience, and substantiated claims.

**Does it look at quotes and borrowed text?**
Yes. A quote or endorsement without attribution or disclosure is a testimonial issue, and text that appears closely paraphrased from other sources is a copyright concern.

**What counts as regulatory language?**
The term refers to content that may need compliance review, as in financial services or healthcare.